# Pairing notes: listing Claude Tag channels from a Go service

Two engineers met to add channel listing to a Go audit service that calls the Claude Tag API (beta, Claude Enterprise organizations only). These are the points they settled.

**The inheritance flag.** The first engineer had seen `include_inherited` only on a read of a single channel. The second pointed out that an organization-wide audit also sets it to `true` on List Slack Workspaces and on List Slack Channels. Go spells it `IncludeInherited`, as C# does. Java and PHP use `includeInherited`.

**Two IDs per workspace.** The draft passed each workspace's `slws_` ID to List Slack Channels. That call needs Slack's own ID for the workspace. In Go and C# the field is `Slack.WorkspaceID`. The JSON name is `slack.workspace_id`, Java uses `slack.workspaceId`, and PHP uses `slack.workspaceID`.

**Naming variables by prefix.** To keep the mistake from returning, they wrote down which system issues each ID:

| Example or prefix | Issued by | Identifies |
|---|---|---|
| `slch_` | Claude Tag API | Channel |
| `slws_` | Claude Tag API | Workspace |
| `capp_` | Claude Tag API | Bundle, a named set of access such as connectors and repositories |
| `btgt_` | Claude Tag API | Bundle target, one attachment of a Bundle |
| `T01ABCD2EFG` | Slack | Workspace, in `slack.workspace_id` |
| `C05HJKL6MNP` | Slack | Channel, in `slack.channel_id` |

**Outcome.** The service stores both workspace IDs. Slack's ID goes to List Slack Channels, and the `slws_` ID is kept for matching Bundle targets later in the audit.